Stateful, long-lived connections come with overhead, and not every use of the Model Context Protocol (MCP) requires them. One approach keeps the default features simple and stateless and brings in such connections only where their functionality is really needed. SEP-2575, "Make MCP Stateless", created on 2025-06-18, embraces this approach to protocol complexity and state and names it the "pay as you go" model.